`read:claude_tag` is the read scope of the Claude Tag API, letting an Enterprise Admin API key view Claude Tag's Slack settings and its Bundles. Claude Tag refers to Claude working in Slack as a teammate. A Bundle, in full a Claude Tag Bundle, is a named set of access (connectors and repositories, for example) that Claude can use in a Slack channel or workspace.